**I never wrote `deletion_protection` anywhere in my Anthropic Terraform config, so why is a replacement being blocked as protected?**

The setting is on by default in Anthropic's Terraform provider (beta), so leaving it out means protection is active on the types that have it. Replacing a protected resource fails just as destroying one does.

The fix takes two steps. First run a separate apply that turns `deletion_protection` off. Then run the destroy or the replacement. If the infrastructure is someone else's, show them the plan and get their agreement before turning protection off or applying.

Don't generalize from this block, because not every resource type has the setting and some resources are unprotected. The provider's deletion-protection docs page and the Terraform Registry cover the individual types.